**Q: Can someone walk me through the clicks for adding our company domain so we can set up single sign-on for Claude?**

Open **Organization and access** in Claude (Team or Enterprise plans) or **Identity and access** in Claude Console; the Console page appears only after working with Sales to enable SSO or completing a merge proposal. Then:

1. In the **Domains** section, click "Add or edit domains."
2. Type each domain into the **Update organization email domains** modal and click "+".
3. Click "Save" once they're all added.
4. Back in **Domains**, click "Verify" to the right of the domain.
5. Enter the domain in the text box and click "Continue".

The next screen shows the DNS TXT record to publish. Save its value before you leave that screen.